Giving Claude a role to play, a goal to pursue or background context is the job of a system prompt. In a Claude Messages API request it can be written as one string or supplied as an array of text blocks. The optional parameter that carries it is named `system` and stands at the top level of the body, beside `messages`:

```json
{
  "system": "Your goal is to explain technical topics in plain English.",
  "messages": [{"role": "user", "content": "Can you explain LLMs?"}]
}
```